**How do I make my deferred tools easier to find with regex tool search? Does the search need the exact tool name?**

An exact name isn't needed. In the Claude API's regex variant, `tool_search_tool_regex_20251119`, searches use broad patterns such as `".*weather.*"` instead of exact matches. The pattern is checked against tool names, descriptions, argument names and argument descriptions, so a keyword in any of those fields can surface a tool marked `defer_loading: true`.

The practical step is to add common keywords to your tool descriptions. Suppose a tool named `get_forecast` never mentions weather in any field. The pattern `".*weather.*"` would miss it. Changing its description to "Get the weather forecast for a location" gives that pattern something to match.